**I assumed all attachments belong in `results.jsonl`, including the HTML page the model generated. Right?**

The `results.jsonl` row is the slot for inputs. In the Claude API eval hill-climbing report, an output artifact is attached to the trace turn that produced it. A trace is the verbatim conversation for one case and repetition, stored as a JSON list of turns in `traces/<id>_rep<k>.json`. Add `attachments` to the relevant turn:

```json
{"role":"assistant","content":"...","attachments":[{"kind":"html","ref":"v2/out/case_3.html"}]}
```

The full report viewer displays the artifact below that turn, which ties the generated page to the exact point in the conversation where it was made.